**How many thinking tokens should I allot per request on Claude Mythos 5.1? I'm porting code that sets a fixed budget.**

You don't allot a number on this model. Claude Mythos 5.1 uses adaptive thinking, which is always on: the model itself decides how much to think. Your means of influence is the effort parameter, which steers that decision and defaults to `high` for Claude Mythos 5.1 on the Claude API.

The fixed budget in your code comes from extended thinking, the manual mode of earlier models in which the developer sets `budget_tokens`. When porting to Claude Mythos 5.1, replace the idea of a manual token budget with a choice of effort. Access to Claude Mythos 5.1 requires verification through one of Anthropic's verification programs.